**AI Companion in the Zoom Meeting SDK**

Anthropic's knowledge-work-plugins repository on GitHub includes a partner-built Zoom plugin for Claude, which helps plan, build and debug Zoom integrations. One of the plugin's Meeting SDK references covers AI Companion in embedded meetings, meaning Zoom meetings that run inside a developer's own app through the Meeting SDK.

According to that reference, the Meeting SDK provides a controller named `InMeetingAICompanionController` for managing AI Companion features within meetings. An app uses it to answer two questions: what the status of AI Companion is, and which of its features are available. The reference describes this access as read-only, so an app cannot enable or disable features through the SDK.

Three features are identified by constants:

| Feature | Constant | What it does |
|---|---|---|
| Query | `QUERY` | Lets someone ask AI Companion questions during the meeting |
| Smart Summary | `SMART_SUMMARY` | Generates a meeting summary automatically |
| Smart Recording | `SMART_RECORDING` | Highlights key moments in the recording |

Query is tied to the live meeting, Smart Summary produces a summary of it, and Smart Recording marks up its recording.

The reference attaches a warning marked as important. The Meeting SDK is for human use cases only, and it does not support bots or AI notetakers. The presence of an AI Companion controller does not change that limit. A developer who wants a bot or automated AI processing is directed to **rtms** instead, which the same reference also lists as the route to real-time transcript access.